Two values per authorization server must stay out of `agent_identity.direct.audiences` in the old release when you roll back self-hosted Claude Managed Agents: its issuer URL and its token endpoint. This applies to deployments using workload authorization grants (beta), where a grant is a short-lived JWT that the server signs and trades for an agent's OAuth access token. With either value listed in that setting, an MCP server could offer an agent token at the authorization server as a grant.